**Q: Our financial year doesn't start in January. If I say "last quarter" with MYOB connected, I'd expect that to follow our financial year. Does it?**

It does, unless you say otherwise. For MYOB, the tax-season-organizer skill in Anthropic's Small Business plugin tells Claude to resolve the business's financial-year dates once, before pulling the profit and loss report, and to reuse them. A reference to "last quarter" or "FYTD" then means the financial year and not the calendar year, unless the owner specifies differently.

Because your financial year is not the calendar year, one more instruction applies: Claude is to state which basis the estimate is on, because the accountant needs that stated.